**Spotting a delegated agent that needs your answer**

In a Claude Managed Agents session with several agents (beta), the one that gets stuck on a tool call may be a subagent. It might have called a custom tool, which runs in your system, or made a call that a permission policy holds for confirmation. A client can see these blocking events on the primary thread, because the server cross-posts them there.